**Rows without a project ID: four common contents**

No-project rows, meaning rows with no project ID in a Usage and Cost Analytics API report grouped by both project and project tag (beta, header `analytics-usage-cost-2026-08-24`), include these kinds of usage, among others:

* Usage outside a project, even when its chat or session has a tag.
* Usage from products that don't record a project.
* Most usage from before reporting by project was available to your organization.
* Some usage that had no project assigned when it occurred, though its session has a project.